A developer prototyping a photo-tagging feature for a wildlife app tests from the terminal. For each local picture, she runs a separate encoding command and splices the unwieldy output into her request by hand.

The `ant` CLI removes that step. Its `@` prefix auto-encodes binary files as base64, so the image's `data` value can simply be a file path with `@` in front. The `source` still declares `type: base64` and the file's `media_type`. This YAML request sends a local JPEG to Claude Opus 5.6 through the Messages API:

```bash
ant messages create <<'YAML'
model: claude-opus-5-6
max_tokens: 1024
messages:
  - role: user
    content:
      - type: image
        source:
          type: base64
          media_type: image/jpeg
          data: "@./vision-example.jpg"
      - type: text
        text: What is in the above image?
YAML
```

To try another JPEG, she changes only the path after the `@`.